# Team Style Guide Excerpt: Feature Imports for the Anthropic C# SDK

These rules cover services that use Anthropic's official C# SDK for file handling, batch work, error handling or platform access.

**Rule 1: Files.** Code that calls `client.Files` takes its Files API types from `Anthropic.Models.Files`.

```csharp
using Anthropic.Models.Files;
```

**Rule 2: Batches.** The Batch API types are nested under the messages namespace. Spell the import in full and do not shorten it by analogy with the Files line.

```csharp
using Anthropic.Models.Messages.Batches;
```

**Rule 3: Errors.** A class that catches API errors imports `Anthropic.Exceptions`. That namespace defines `AnthropicApiException`, `AnthropicRateLimitException` and `Anthropic5xxException`, among others. Note that the path has no `Models` segment.

```csharp
using Anthropic.Exceptions;
```

**Rule 4: Platform clients.** A `using` line is not sufficient for these, because the platform clients come as separate NuGet packages. A change that introduces one must add the package reference too. Reviewers compare the class name with this table:

| Namespace | Client class |
|---|---|
| `Anthropic.Aws` | `AnthropicAwsClient` |
| `Anthropic.Bedrock` | `AnthropicBedrockMantleClient` |
| `Anthropic.Foundry` | `AnthropicFoundryClient` |
| `Anthropic.Vertex` | `AnthropicVertexClient` |

`Anthropic.Aws` and `Anthropic.Bedrock` are distinct namespaces with distinct client classes, so name the intended one in the pull request description.

**Applying the rules.** A nightly job that submits batches and handles rate-limit errors needs the imports from Rules 2 and 3. A utility that downloads output with `client.Files.Download(fileId)` and catches `AnthropicApiException` needs those from Rules 1 and 3. Rule 4 applies only when a service uses one of the four platform clients in the table.